**Q: How do you update an artifact that's already published without ending up with a second copy? And where does the page's name come from? (Claude Agent SDK, TypeScript)**

Both are publish fields on the `Artifact` tool, which turns a local `.html` or `.md` file into a hosted page. Put the existing artifact's address in `url`, and the publish updates that artifact in place instead of creating a new one. The `title` field supplies the name shown in the browser tab and the gallery when the HTML file has no `<title>` tag.

```json
{ "file_path": "dashboard.html", "url": "<existing artifact URL>", "title": "Sales dashboard" }
```

The tool is off by default in Agent SDK sessions, and API-key sessions don't meet the conditions for publishing.